Getting each customer's Claude API traffic attributed separately takes work on every request, not just a one-time registration. An organization creates a profile per end customer (a customer of its product or platform that uses Claude), includes the matching ID whenever it calls the API for that customer, and then verifies that those requests do carry an ID. These are the first two steps of setting up user profiles.